**A merge waiting on approvals set by a repository policy**

A GitHub merge can be blocked until the approvals that a repository's policy file asks for are in place. This happens on branches that require a particular check, one whose job is to report who still has to approve the pull request. The check follows the policy file in the repository. It is named **Claude Approvals**, after the feature that adds it to every pull request that it evaluates.